**`jwks` is an object with a `type`. Which type for a normal OIDC provider?**

That depends on whether the provider serves `/.well-known/openid-configuration` at its issuer URL. If it does, use `{"type": "discovery"}`.

In Claude Platform's Workload Identity Federation (WIF), a federation issuer (ID prefix `fdis_`) registers an OIDC identity provider with your organization. Its `jwks` field controls how Anthropic fetches that provider's signing keys. The field is a discriminated union, which means `type` selects the variant and determines which other keys belong in the object. The discovery variant needs nothing beyond `type`:

```json
{"type": "discovery"}
```

The two remaining variants are `explicit_url`, which takes a `url`, and `inline`, which takes `keys`. Creating an issuer through the Admin API requires an `org:admin` OAuth token.